A sales operations lead keeps prospects in scattered notes and repeats the same research every few weeks. She wants to group companies and people into collections, review or discard those collections, and keep a query around for later.

The Specter plugin for Claude includes tools for both needs. Four deal with lists, and two deal with saved searches:

```
create_list
delete_list
get_lists
get_list_items
create_saved_search
delete_saved_search
```

These names line up with what Specter's marketplace listing promises: users can build lists of companies and people and revisit saved searches to discover new matches, all within the conversation. Going by the names, the list tools cover creating a list, deleting one, getting the lists and getting a list's items, while the saved-search pair covers creating and deleting.